**Is this an API bug? A streamed Claude tool call starts with `input` as an object, then the deltas are strings. My typed client doesn't like the mismatch.**

It is intentional. In streamed tool use on the Claude Messages API, the two values have separate jobs. The empty object, `input: {}`, in the `content_block_start` event reserves the tool call's slot in the content array. The `partial_json` strings in the later `input_json_delta` events are what construct the real value. Model them separately in your types: treat the initial object as a marker, keep a string buffer for the fragments, and get the actual input by parsing that buffer when `content_block_stop` arrives.